Gareth Jones, Product and Research Lead at Quora, described how Claude Opus 4.6 works when dynamic filtering is enabled for web search. In Anthropic's February 17, 2026 announcement he said the model "behaves like an actual researcher, writing Python to parse, filter, and cross-reference results rather than reasoning over raw HTML in context." Dynamic filtering is the feature that lets Claude write and run code on search results before they reach the context window.